HIPAA-ready organizations and organizations with customer-managed encryption keys have no option to let members invite outsiders to a Claude chat. On Team and Enterprise plans, an admin might look through Organization settings > Data and privacy for the external sharing control and not find it in the Sharing section. Its absence means the organization doesn't have access to it. The control that goes missing in these cases is Share chats externally.